**Q: Claude MCP connector error messages: what are the main ones and what does each mean?**

Claude, on claude.ai and in the desktop app, shows three main messages when an MCP server used as a connector fails:

- **"Couldn't reach the MCP server"**: Claude was unable to finish the connection handshake with the server.
- **"Authorization with the MCP server failed"**: either the OAuth sign-in flow began and never completed, or the server URL redirects to a different host.
- **"Unexpected error while invoking tool"**: the connector is already connected, and a call to one of its tools failed.

Each message covers several possible causes on the server developer's side, so treat the wording as a pointer to which stage broke and then investigate the causes for that stage.